The instrument-data-to-allotrope skill in Anthropic's Bio-Research plugin includes auto-detection patterns, which it uses to attempt to identify an instrument type from file contents. Its general pattern for plate readers has three parts: well identifiers in the A1-H12 pattern, columns named "Plate", "Well" and "Sample", and a block-based structure with metadata headers. Its ELISA pattern also has three: standard curve data with concentrations, OD/absorbance readings, and sample/blank/standard classification.